**I have a firm $20 limit for a job. Is it safe to set the Managed Agents budget to exactly `"2000"`?**

Set it lower if $20 of list cost must not be exceeded. A session budget in Claude Managed Agents (beta) is a bound on new work, not an exact stopping point. Model spend beyond the cap is at most the cost of one model request for each thread, so a session with four threads could overshoot by up to four requests. The tool calls in such a request's response still run too, and their web searches and running time also count toward list cost (the session's total at public list rates). Size the cap with that margin below your true limit.